On a planning spreadsheet for an insurance-quote comparison site, one row per platform lists where Claude Opus 4.5 is called: the Claude API, Claude Platform on AWS, and Amazon Bedrock. The platform engineer wants to paste one shutdown date down the whole column.

One date covers only two of those rows. Anthropic's November 23, 2026 announcement set January 22, 2027 as the retirement date for Claude Opus 4.5 (`claude-opus-4-5-20251101`) on the Claude API, and applied the same date to Claude Platform on AWS and Claude Models on Google Cloud (Anthropic managed). All three are operated by Anthropic.

Amazon Bedrock is partner-operated, as is Claude Models on Google Cloud (Google managed). These platforms set their own retirement schedules, so the model's status and dates can differ there. The engineer fills the Bedrock row from that platform's model table.